**There's a `po_raised` field on the selection record, so supplier-quote-request creates the purchase order and flips it to true?**

It does not. In the claude-for-manufacturing plugin, `po_raised` is a required boolean on the selection record, and the `supplier-quote-request` skill always writes it as `false`. Raising a purchase order is the buyer's job, done in the ERP system, which the supplier-bid contract names as NetSuite or Infor M3. The skill records which bid the buyer chose and writes nothing to the ERP. Even the contract's worked example, where the decision is `award`, ends with this line:

```yaml
po_raised: false
```